# Prerequisites for federated agent access in Claude Tag

Federated agent access lets Claude Tag, acting in Slack channels under your organization's agent identity, prove who it is to your systems with a short-lived, signed token instead of a credential stored in Claude. The system that accepts the token can be a gateway, an AWS role, a Google Cloud identity, or an OAuth 2.0 authorization server. Four things should be settled before setup starts.

**The page has to be available.** In the admin console, **Federated agent access** is listed under **Claude Tag** in the left navigation. Organizations whose compliance configuration excludes federated agent access don't see the entry.

**Someone with the right role makes the connection.** Two kinds of people can do this in the console: an organization Owner, or an admin who holds full Claude Tag management permission.

**Someone configures your side.** The receiving system belongs to you, so your own cloud or gateway administrator sets it up. Depending on the connection type, that person is the gateway operator, your AWS or Google Cloud IAM administrator, or the operator of your authorization server. The setup page for each connection type lists the values they configure.

**The scope is decided.** Work out in advance whether Claude should use the connection in particular channels, in particular workspaces, or in all of Slack. A connection is held in a bundle, the grouping that is applied to places in Slack, and it takes effect wherever that bundle applies. The limits for channels with guests and for Slack Connect channels still hold inside that scope.